A tax attorney uses a third-party AI drafting service built for tax work. He would like to pull Thomson Reuters material into Claude and then pass it along to that service. The Usage Terms on the CoCounsel Legal connector's listing page forbid this. Users must not provide or make Thomson Reuters content available to another "Professional AI Tool," meaning a third-party application or service whose primary purpose is to perform legal, audit, tax, compliance, or accounting research, analysis, drafting, summarization, automation, or similar tasks using artificial intelligence.

The route makes no difference. The prohibition applies whether the content is handed over directly or through any tool, agent, model, or interface, including a model context protocol (MCP) connection. The attorney may not supply the content to the drafting service himself, and he may not let an agent or an MCP connection deliver it.